An organization that wants to configure Claude's Slack behavior from code must be a Claude Enterprise organization, because the interface for this job is limited to that plan. That interface is the Claude Tag API. It has beta status, and the beta header value that identifies it is `experimental-claude-tag-2026-10-21`.